**Q: If I say "write the 8D" to the Claude for Manufacturing plugin, I get all eight sections filled in, right?**

No, you get six of them. An 8D is a corrective action report organized in eight steps, D1 through D8. The plugin's `root-cause-capa` skill, which responds to requests such as "write the 8D" and "the customer wants a corrective action report", drafts D1 through D5 and D7. It leaves D6 and D8 empty on purpose, because those two steps need something to actually have happened. Blank D6 and D8 entries in a fresh draft are therefore the expected result.